Qonto's analyst agent, which runs on Claude and answers questions about past and present transactions, let one user rebuild four years of cash flow from a single conversation. The account comes from Allison Pianpanya, Staff Product Marketing Manager for Qonto's AI Lab, in Anthropic's case study. She said of the user: "He identified tax credits, categorized grants, and got a detailed breakdown of his expenses without even opening a spreadsheet."